Component registration is the step in which Claude Code makes a plugin's components, such as its commands, agents and skills, available for use. According to `component-patterns.md`, a reference in the plugin-structure skill of Anthropic's plugin-dev plugin, registration takes place during Claude Code initialization and is not continuous. It belongs to the discovery phase that runs when Claude Code starts.